**What should the Tools slice look like for an order lookup that code execution can call?**

Brand new to the Anthropic Go SDK. I have an order lookup function, I'd like programmatic tool calling on it, and I want to include a sample id too. How many entries go in `Tools`?

**Answer:** Two. The first declares the code execution tool. The second is your own tool, where `AllowedCallers` names that code execution tool and `InputExamples` carries the sample. All of it is non-beta.

```go
Tools: []anthropic.ToolUnionParam{
    {OfCodeExecutionTool20260120: &anthropic.CodeExecutionTool20260120Param{}},
    {OfTool: &anthropic.ToolParam{
        Name:           "lookup_order",
        Description:    anthropic.String("Look up an order by id. Returns it as JSON."),
        InputSchema:    anthropic.ToolInputSchemaParam{Properties: map[string]any{"order_id": map[string]any{"type": "string"}}, Required: []string{"order_id"}},
        AllowedCallers: []string{"code_execution_20260120"},
        InputExamples:  []map[string]any{{"order_id": "A-1001"}},
    }},
},
```

When you answer a pending call, send the container id and a user message holding only `tool_result` blocks.